Because a tunnel client reads its connect token at startup, a Docker Compose host of a Claude Enterprise MCP tunnel adopts a new token by starting one more client next to the running one. This requires a tunnel under its tunnel client limit, and a single shell in the deployment directory.

```bash
OLD=$(docker compose ps -aq tunnel-client)
docker compose up -d --no-deps --no-recreate --scale tunnel-client=2 tunnel-client
NEW=$(docker compose ps -aq tunnel-client | grep -v "$OLD")
```

The first line saves the original container ID, and `grep -v` filters it out so that `NEW` identifies the added container. The flag that raises the count to two is `--scale tunnel-client=2`.